# Anatomy of a tool handler in the MCP Go SDK

In the Model Context Protocol (MCP), a tool is a function that an LLM can call, with user approval. When you build a server with the MCP Go SDK (`github.com/modelcontextprotocol/go-sdk/mcp`), the tool's logic lives in a handler, an ordinary Go function that executes the work when the tool is called. A weather server's forecast handler is declared like this:

```go
type ForecastInput struct {
	Latitude  float64 `json:"latitude" jsonschema:"Latitude of the location"`
	Longitude float64 `json:"longitude" jsonschema:"Longitude of the location"`
}

func getForecast(ctx context.Context, req *mcp.CallToolRequest, input ForecastInput) (
	*mcp.CallToolResult, any, error,
)
```

The first two parameters are the context and the call request. The third is a typed struct that carries the tool's arguments, so the body reads `input.Latitude` and `input.Longitude` directly.

Three values come back. For text output, the handler wraps its string in an `mcp.TextContent`, places that in the `Content` slice, and returns `nil` for the other two values:

```go
return &mcp.CallToolResult{
	Content: []mcp.Content{
		&mcp.TextContent{Text: result},
	},
}, nil, nil
```

The weather server reports failures in nearly the same shape. If a request to the National Weather Service fails, the handler returns a result whose text explains the problem and whose `IsError` field is `true`. The Go `error` value remains `nil`.

`mcp.AddTool` registers the handler on a server. It takes three things: the server, an `mcp.Tool` with a name and description, and the handler function.

```go
mcp.AddTool(server, &mcp.Tool{
	Name:        "get_forecast",
	Description: "Get weather forecast for a location",
}, getForecast)
```